**I always assumed that Claude asks for one computer action, waits for my result, then asks for the next. Can my loop just grab the first tool call on Claude Opus 5.6?**

That assumption breaks with Claude Opus 5.6. Through the `computer_toolset_20260801` toolset, which the model requires for computer use, Claude Opus 5.6 can send several actions at once. A single turn can therefore contain more than one `tool_use` block, the response block that requests a tool call.

Your agent loop, the code that runs the actions and returns the results, has to go through every `tool_use` block in the turn. For each one, read the action from `name` rather than `input.action`, and echo its `toolset_name` on the matching result.